**What to take from `cma-server-db` and `cma-server-keys` before they're gone**

`cma-server-db` and `cma-server-keys` hold what you need to use an outside database again after uninstalling self-hosted Claude Managed Agents from Kubernetes. The uninstall deletes these Secrets while the database itself remains. Before starting, copy the database password, the encryption key, and any earlier keys in `CMA_STORE__CREDENTIALS_ENCRYPTION_KEYS_RETIRING`. With `earlierNames: true` in the server values file, the Secrets carry their earlier names, so look them up under those.